A Claude Console account, available at `https://platform.claude.com/`, is one of two things a developer needs in order to use the Claude API. The other is a way to authenticate. The Claude Console also contains the playground, found at `platform.claude.com/playground`, where a developer can try the API in a browser first.